Schema-transforming helpers come with the Claude SDKs as part of structured outputs, the Claude API feature that makes Claude's response follow a JSON schema sent with the request. Their job is to transform schemas. The Rust SDK offers a concrete case: passing a schema through `anthropic::json_schema::transform()` before sending it moves constraints that the API does not support into field descriptions. The schema travels in the request's `output_config.format` field. Structured outputs are stable on the Claude API, Amazon Bedrock, Claude Platform on AWS, Claude Models on Google Cloud and Microsoft Foundry, with supported models including `claude-opus-5-6` and `claude-haiku-5-5`.